**`target` on a federation rule**

`target` (type `BetaServiceAccountTarget`) names the identity that access tokens minted through a Claude API federation rule act as. In a request to the beta endpoint `POST /v1/organizations/federation_rules`, it is currently always a `service_account` target. Code that reads `target` from a returned rule should check `type` before it reads the other fields.

```json
"target": {
  "service_account_id": "svac_01SDCCSbTxrXDpWc1phhtcfK",
  "type": "service_account"
}
```